Who sends the second attempt: your code or the SDK? When middleware in the Anthropic PHP SDK (code wrapped around each HTTP request) wants a request tried again, either answer works. For your code to do it, call the `$next` closure, which sends the request, more than once. For the SDK to do it, throw an exception that it treats as a signal to retry. If the retries have run out, the SDK throws that same exception without altering it. Its class is `Anthropic\Core\Exceptions\RetryableException`.